`/client-intake` and `/draft [doc type]` are two student commands in the legal-clinic plugin of Anthropic's anthropics/claude-for-legal repository, a plugin for law school clinics. `/client-intake` is used for a client interview and produces a formatted case summary with issues spotted, conflict flags and triage. `/draft [doc type]` is used when a student needs a first draft of a common document. It fills a practice-area template from case notes, and the result is a starting point, not final.